# Pre-mortem: four ways a ZDR launch on the Claude API could go wrong

Imagine a platform with Legacy ZDR that is about to offer zero data retention (ZDR) to eligible end customers, meaning the companies it serves. Its team lists the failures it wants to rule out before an admin accepts the Platform Zero Data Retention terms in the Verification Portal.

**Failure 1: one workspace for everybody.** On the models that the terms cover, eligible end customers' requests must go through a workspace with ZDR, and ineligible end customers' requests through a separate workspace with 30-day retention. The workspace is the dividing unit on the Claude API, and likewise on Claude Platform on AWS and Claude Models on Google Cloud (Anthropic managed).

**Failure 2: leaving ineligible traffic in the Default Workspace.** Once access is on, it reaches every workspace in the serving organization that lacks 30-day retention, and the Default Workspace is no exception. The prevention is sequence: build the 30-day workspace before ineligible end customers' requests go to these models.

**Failure 3: treating a reseller as fully eligible.** One eligible end customer uses Claude for its staff and also offers Claude to its own customers. Only the staff's internal use can have ZDR. The requests made for its customers belong in the 30-day workspace, so the router has to tell the two apart.

**Failure 4: mixing in the platform's own calls.** The platform's own usage goes in a third workspace, apart from both end-customer groups. On platforms that separate by account, project or subscription, it goes in a third one of those.